**`use_guid` on the `aud` optional claim in Microsoft Entra**

`use_guid` is a property of the `aud` (audience) optional claim that lets a Microsoft Entra API app registration stay on v1.0 access tokens when an MCP server is connected to Claude as a connector. Add the claim with this property before adding the MCP server URL as an Application ID URI. Afterwards, `aud` is the API app's Application (client) ID in every access token, so first confirm that each service validating these tokens accepts that ID.